**Q: I assumed the opening background part would be loose, open-ended questions to get the witness talking. Is that how the outline handles it?**

The template goes the other way. In the `/deposition-prep` skill of the litigation-legal plugin (Anthropic's claude-for-legal repository), section I, Background, calls for closed questions that each cover one fact. Their job is to lock in the uncontroversial facts. The skill places background first so those facts are fixed before the witness becomes defensive, and it lists role, tenure, responsibilities, reporting structure and interactions with the key players as topics. The template instruction is:

```markdown
## I. Background

[Questions — closed, one fact each. Lock in the uncontroversial stuff.]
```